**How should `SKILL.md` refer to a script in my Claude skill? I was going to hardcode the path from my laptop.**

Don't hardcode it. Reference the script through `${CLAUDE_SKILL_DIR}`, so that the path resolves wherever the skill ends up installed. A path copied from your own machine points to one specific location, while `${CLAUDE_SKILL_DIR}` works no matter where the skill folder lives. For a script stored at `scripts/check_contrast.py` inside the skill folder, the step in `SKILL.md` would read:

```markdown
4. Before you finish, run `python3 ${CLAUDE_SKILL_DIR}/scripts/check_contrast.py` on any color pairs you chose.
```

Use the same pattern for any other code in the skill's `scripts/` folder that Claude should run while following the skill.